**Design note: an onboarding track on tools for new engineers**

*Goal.* New team members should study everything about tools in the Claude Academy course "Building with the Claude API". Tools appear in more than one module, so this track assigns four.

*First assignment: "Tool use with Claude".* This module is the course's direct treatment of the topic. It teaches tool functions, tool schemas, how to handle message blocks and how to send tool results. It goes on to multi-turn conversations that involve tools, the use of multiple tools, and fine-grained tool calling. Two specific tools get a lesson each, namely the text edit tool and the web search tool.

*Second assignment: "Model Context Protocol".* Tools return here in the lesson on defining tools with MCP, the short name for the protocol. The module also covers MCP clients, the server inspector and the implementation of a client. Resources and prompts have two lessons apiece: resources are defined and then accessed, and prompts are defined and then used in the client.

*Third assignment: "Anthropic apps - Claude Code and computer use".* The reason to include it is its lesson on enhancements with MCP servers, which comes after Claude Code setup and Claude Code in action.

*Fourth assignment: "Agents and workflows".* Its lesson on agents and tools ties the track together. Around it are lessons on three workflow types (parallelization, chaining and routing), environment inspection, and a comparison of workflows with agents.

*Ordering.* The four assignments follow the sequence in which the course lists these modules.